A hotel chain's guest portal sits behind an older gateway that checks only RSA signatures. Its developer adds Claude account login, and the gateway refuses every token because the signature uses elliptic curves.

With signing in with Claude, a Beta Service on Claude Platform, an app's ID tokens use ES256 by default. The app can be switched to RS256, which uses RSA keys, in the Claude Console.

The discovery document lists both algorithms, but that isn't a reason to allow both. An app should accept only the algorithm it is set to, except during a switch.

Refreshes follow the same setting. Once the switch takes effect, a refresh returns an ID token signed with the new algorithm, even for guests who signed in earlier. The portal's refresh code therefore has to expect RS256 from then on.